Subtitling a ten-part documentary takes an agent hours, so its developer built a timer that injects "save where you are" every few turns. On the Claude API, the memory tool (files under `/memories` that persist between sessions, stored by the application) already comes with that message. When a request to `claude-opus-5-6` includes `{"type": "memory_20250818", "name": "memory"}` in `tools`, the API extends the system prompt automatically. The added text asks Claude to record status, progress and thoughts in memory while working, and its final line reads:

```text
ASSUME INTERRUPTION: Your context window might be reset at any moment, so you risk losing any progress that is not recorded in your memory directory.
```

The developer has no need to send this wording. What remains is the client-side handler, since Claude only requests each save and the application carries it out.